**Opening a conversation with piped text on macOS or Linux**

A backend developer on Linux wants to hand Claude Code an opening question from the shell and then keep typing follow-ups. He wonders whether a pipe will break the keyboard, since it replaces standard input:

```bash
echo "your question" | claude
```

On macOS and Linux this works. When `claude` runs without `-p` and stdin is piped or redirected, Claude Code reads keystrokes from `/dev/tty` and starts the interactive session, using any piped text as the first prompt.

The exception is an environment where `/dev/tty` can't be opened. Claude Code then shows `Claude Code can't read the keyboard here`, and the first line of the message names `/dev/tty` in place of the Windows wording. His Windows teammates can't copy the trick, because there Claude Code prints the message and exits with code 1.